Requests from a travel-itinerary builder start getting rejected right after its developer points the code at a cheaper Claude tier. Only the model name changed; the request still sends the previous `thinking` configuration and a fixed effort level.

Those carried-over settings are the first things to check. Before stepping down a tier on the Claude API, confirm which parameters and effort levels the target supports. That includes the `thinking` configuration the code currently sends, which the target model may reject.

Effort needs the same care, since both the default and the supported range vary by model. A hardcoded level should give way to the target tier's own default, and the effort sweep against the eval proceeds downward from that point. Where a tier has no `effort` support, there is nothing to sweep, and the model is evaluated at its single default only.